Priya leads a two-person team that is adding live video lessons to a language school's website. The video library emits many kinds of notifications, and she has to decide which ones the first release cannot skip.

Her team builds on the Zoom Video SDK for Web, and a guide to this question ships in the Zoom plugin, a partner-built Claude plugin in Anthropic's knowledge-work-plugins GitHub repository. The plugin's video-sdk skill includes an event-handling guide, at `skills/video-sdk/web/examples/event-handling.md`, that groups five families under the heading "Critical Events (Must Handle)": connection, participant, video, audio and screen share events. The guide calls these essential for any Video SDK application.

Priya puts handlers for those five families into the first milestone. Chat, recording, live transcription and device events have their own headings later in the guide, outside that critical group.